Writing and auditing quantitative code, such as trading logic and data pipelines kept under version control, is a use that Anthropic attributes to finance firms in its guide "Claude for the financial industry." The teams involved are technical ones: quantitative researchers, data engineers, and platform teams that build internal tools. They build, refactor and test inside a repo, from a terminal or an IDE, with the command-line interface called Claude Code.